At a furniture retailer, Dayo is putting together a catalog of the custom tools attached to the company's agents, so that new developers can see what already exists. He needs to know which details he can pull for each one.

The `anthropic_beta_agents` data source in the Anthropic Terraform provider gives him four. The provider is in public beta and manages Claude Managed Agents resources as code. Each agent in `items` has a `tools` list, and a custom tool is described at `items.tools.custom` with these read-only attributes:

- `name` (String)
- `description` (String)
- `input_schema` (String), the JSON Schema for the tool's input parameters
- `permission_policy`, the permission policy for this tool

```hcl
data "anthropic_beta_agents" "catalog" {
  include_archived = true
}
```

Dayo sets `include_archived` because archived agents are left out by default and he wants their custom tools listed too.